# Pre-flight checklist: replacing the S3 bucket behind EFS workspaces

Work through this list before and during a bucket replacement in the Claude Console. It applies to Enterprise Frontier Safeguards (EFS, in beta) on Claude Platform, where workspaces store Sealed Safety Data in a customer-owned Amazon S3 bucket.

**Before creating anything**

- [ ] If the target is a Google Cloud Storage bucket rather than another S3 bucket, we have spoken with our Anthropic account team, since Anthropic caps how many buckets there can be.
- [ ] If we run on Claude Platform on AWS, we have asked the account team about the change, whatever the target.

**While building the new bucket**

- [ ] It has a CloudFormation stack of its own, or a separate Terraform folder.
- [ ] Nobody has edited the existing stack to reference the new bucket. That edit would lock Anthropic out of the old bucket while our data is still in it.
- [ ] The new bucket is created and connected before any workspace is touched.

**In every workspace on the old bucket**

- [ ] The new bucket is chosen under **Sealed Safety Data storage**, directly replacing the old one. Taking the old bucket off first can send new Sealed Safety Data to Anthropic-managed storage.
- [ ] If **Safety Case and Transcript storage** also points at the old bucket, the new bucket is chosen there too.
- [ ] Only then do we save.

**After saving**

- [ ] The old bucket and Anthropic's access to it are untouched. The switch isn't instant, and the old bucket can keep receiving new Sealed Safety Data even after the first objects appear in the new one. Removing either early risks losing that data.